A waiver covering fact work product does not, by that alone, extend to opinion work product. Courts typically draw a line between the two categories and give the opinion kind stronger protection. Claude receives this point as part of the waiver guidance it is to apply when reviewing a privilege log, and the guidance is written in the privilege-log-review skill from the litigation-legal plugin in Anthropic's claude-for-legal repository.